Two remedies bring back an MCP tunnel install in Claude Enterprise whose requests began failing because its certificate authority (CA) was taken away: have an Owner add that CA again, or replace the CA the install uses. The cause in this situation is CA revocation, which is immediate and reaches any install still using the revoked CA. As an example, if three installs serve a tunnel and one remains on the CA being revoked, that install's requests fail from the moment of revocation until either remedy is applied.